Adspirer Ads & Performance Marketing Agent, a Claude marketplace plugin for paid media, has ten tools in addition to its platform-named ones such as `google_ads`. Five begin with `get_`: `get_campaign_performance`, `get_meta_campaign_performance`, `get_connections_status`, `get_usage_status` and `get_tool_schema`. The other five in its listing are `audit_conversion_tracking`, `monitoring_and_reporting`, `search_tools`, `start_here` and `switch_primary_account`.